**Replay and its fallback in message threads**

Replay is how an application recovers when a message thread (beta, Claude Messages API) returns a 404 with `thread_not_found`. Take the entire conversation from the application's own copy and send it with `system` and `tools` in a new create request:

```json
"thread": {"type": "create"}
```

Continue from the `id` of that response. Should the very next continue request return `thread_not_found` as well, the API may be unable to store this conversation, a very large one for example. Send it without `thread` in that case.